A connection to api.pagespool.com is made by a component called Pagespool for D3. That component is one of a pair, the other being sankey-diagram-maker. Together they are the two items included in a Claude marketplace plugin by Pagespool for making Sankey diagrams, in which bands are as wide as their amounts. The plugin containing them is Sankey Diagram Maker.